A graduate student, Rafael, is surveying several scientific papers for his thesis project. Short answers haven't helped, because his advisor will ask where each claim came from, and he has been tracking sources by hand in a spreadsheet.

Claude's research feature addresses both problems. It can synthesize information across multiple sources with proper citations, and it produces a longer final report. Rafael gets findings from several sources woven together, along with citations that show their origin.

He uses research and describes the question his project covers. Analyzing multiple scientific papers is also a good case for combining research with extended thinking, Claude's feature for complex reasoning, so that Claude plans its approach thoughtfully while gathering information comprehensively. When Rafael only needs one quick fact, Claude's web search is the better fit, since it suits queries answered in one or two tool calls.